**Controlling hooks that run on a remote machine**

During an SSH remote session in Claude Desktop on third-party (3P), available from version 1.40609.0, the Claude Code engine works on a remote host. Commands, hooks and local MCP (Model Context Protocol) servers on that machine carry the SSH user's identity, and cloud credentials stored there may be within their reach. For the hooks that come from plugins, administrators have a control of their own: they can control plugin hooks on the host.